Imagine the first apply of the Google Cloud Terraform file for Enterprise Frontier Safeguards (beta) customer-owned storage proposes 40 additions, or includes a change. Decline with `no`, replace `customer-bucket-setup-gcs.tf` with a newly downloaded copy, and run `terraform init` and `terraform apply` a second time. Should the numbers remain off, get in touch with your Anthropic account team. The one first-run summary that justifies answering `yes` at the `Enter a value:` prompt is `Plan: 42 to add, 0 to change, 0 to destroy.`